An English language development specialist supports a classroom of multilingual learners, and she has seen handouts that guessed at a language for translations and guessed wrong. She asks how a generated lesson would handle this when the classroom teacher has not said which languages students speak.

Anthropic's `k12-lesson-plan-creation` skill, part of the anthropics/k12-teacher-skills repository behind Claude for Teachers, has two rules for it in its output contract. Claude is told to say "home language" instead of naming a specific language. Claude is also told to print translations only into a language the teacher has named. So when no language has been given, the documents use the general phrase and carry no translated text. If the specialist wants printed translations, the teacher needs to name the language.